**Reconciling a Claude API bill against response text**

*I tokenize the text that comes back and bill my internal teams from that. With thinking on, my totals fall short of the real charges. Is my counting off?*

The method is the problem. With thinking, the visible text of a Claude API response isn't a measure of what you pay. `usage.output_tokens` is the number billed for the response, and it includes the full thinking, so it won't match what you can read.

```json
{
  "usage": {
    "input_tokens": 64,
    "output_tokens": 505,
    "output_tokens_details": {
      "thinking_tokens": 163
    }
  }
}
```

This response is billed for 505 output tokens, thinking included. Charge your teams from that field instead of from a count of the returned text.